**Why file searches moved into Bash on macOS and Linux**

After an update, Kenji noticed that Claude Code on his Mac looked through his monorepo with shell commands rather than its separate search tools. His teammate on Windows saw no difference, and Kenji suspected a broken install.

The behavior was intentional. In Claude Code 2.1.117 (April 22, 2026), native builds on macOS and Linux replaced the `Glob` and `Grep` tools, used for finding files and searching their contents, with embedded `bfs` and `ugrep`. These became available through the Bash tool, the tool that runs shell commands. The stated benefit was faster searches without a separate tool round-trip.

Windows builds and npm-installed builds were unchanged, which explains his teammate's experience. Because `bfs` and `ugrep` came embedded in the native build, Kenji has nothing to repair.